**If my company has a clunky process, would TAMKO's CEO say to automate it with AI right away?**

He would say the opposite. David Humphreys, Chairman and CEO of TAMKO Building Products, warned other CEOs: "Don't automate a bad process; fix the process first." That warning was part of wider advice on AI that began, "Commit to it, burn the ships, and don't look back." He told CEOs to put dedicated people on AI, connect their data first, and aim it at their most important problems. Humphreys also recommended celebrating wins loudly and sharing what works between teams.